Which aggregator should collect the events of a beta stream in C#? The answer depends on where the stream was created. In the Claude API C# SDK, an aggregator gathers events while code reads them, so the final message does not have to be pieced together from deltas. Streams from the regular `client.Messages` are collected with `MessageContentAggregator`, while a stream that comes from `client.Beta.Messages` calls for `BetaMessageContentAggregator`.